A pull request to the Anthropic SDK for Python lands in front of Tomasz, a QA engineer who reviews open-source changes on weekends. Its tests replace internal objects with stand-ins and call underscore-prefixed functions directly. Everything is green, yet he doubts the tests would notice a malformed request.

His doubt matches the CLAUDE.md contributor guide of the `anthropics/anthropic-sdk-python` repository. It tells contributors: "Don't use `MagicMock` or call private methods, because those tests keep passing when the wire behaviour breaks." Wire behaviour means the HTTP requests and headers the SDK really sends.

Tomasz asks the author to rewrite the tests the way the guide prescribes: call the public API, mock HTTP with `respx` or an `httpx2.MockTransport`, and assert on the wire request and headers.